To confirm that an offer letter is complete, Claude looks for a stated start date, title, salary and reporting structure, equity terms (if any) that match the plan, and an integration clause so that the letter is the whole deal. It also checks that contingencies are clear, namely the background check, reference, and an I-9 in the US or the applicable jurisdiction's right-to-work verification. For US letters only, at-will language must be present and not undermined elsewhere. These items form the offer-letter checklist in Step 5 of hiring-review, a skill in Anthropic's employment-legal plugin (claude-for-legal).